An online math tutor wants to sketch graphs during lessons while his student draws on the same surface. His question for the developer he hired is how a line drawn on one screen shows up on the other.

The collaborative whiteboard sample in the Zoom plugin's In-Meeting Apps guide, in Anthropic's knowledge-work-plugins repository, syncs an HTML canvas in real time. Each mouse movement while drawing becomes a stroke object with `from` and `to` coordinates, a color and a width. The stroke is drawn locally and then broadcast:

```javascript
const stroke = {
  from: { x: lastX, y: lastY },
  to: { x: e.offsetX, y: e.offsetY },
  color: currentColor,
  width: currentWidth
};

drawStroke(stroke);
broadcastStroke(stroke);  // Sync with others
```

Strokes arriving from remote participants go through the same `drawStroke` function:

```javascript
onRemoteStroke((stroke) => {
  drawStroke(stroke);
});
```

The sample uses `broadcastStroke` and `onRemoteStroke` without defining them, so the developer supplies those.